A member object in the example 200 response of the Claude API's List RBAC Group Members endpoint (beta, Claude Enterprise organizations only) shows five fields: `created_at`, `email`, `rbac_group_id`, `type` and `user_id`. The `created_at` value is a timestamp.

```json
{
  "created_at": "2024-10-30T23:58:27.427722Z",
  "email": "user@example.com",
  "rbac_group_id": "rbac_group_012rppKaSVsmTo6NqRDXQXNF",
  "type": "rbac_group_member",
  "user_id": "user_01WxYzAbCdEfGhJkMnPqRsTu"
}
```

Objects like this one are the items of the response's `data` array.